# Decision guide: which channel should deliver the Claude for M365 collector keys?

This guide is for direct-provider deployments of Claude for M365 (the Excel, PowerPoint, Word, and Outlook add-ins), meaning those that authenticate against Amazon Bedrock, Google Cloud Vertex AI, Microsoft Foundry, or a gateway. The keys in question configure a custom OpenTelemetry collector. They include `otlp_endpoint`, the collector's base URL, and `otlp_headers`, its optional authentication headers.

**You do not want to edit anything by hand.** Use the `claude-for-msft-365-install` setup plugin, which writes the keys for you.

**You maintain a custom manifest.** Append the keys to the taskpane URL. Place `otlp_headers` after `#`, which keeps the credential out of server request logs:

```text
https://pivot.claude.ai/?otlp_endpoint=https://otel-collector.example.com#otlp_headers=Authorization=Bearer%20<token>
```

**You run a bootstrap endpoint.** Return the keys in its JSON response. When the manifest and the bootstrap response both carry a key, the bootstrap value wins.

**You sign users in through your own Entra app registration.** With `entra_sso=1` set, the keys can travel as ID token claims. Do not put `otlp_headers` in a claim when it contains a credential, since other users can likely read extension attributes. Send that key through a bootstrap endpoint.

## Weigh the cost of a later correction

The add-in refuses faulty addresses, such as one that is not a valid URL. If the bad address came from the manifest URL or an Entra ID claim, users who are already connected get the corrected one only after logging out and signing in again. That logout deletes their saved Outlook conversations and their writing style, so check the address carefully before delivering it through either of those two channels.